# Security briefing: the environment key in the self-hosted Docker demo

**Subject.** The baseline Docker demo under `managed-agents/self-hosted-sandboxes/docker` in Anthropic's claude-quickstarts repository, which runs each managed-agent session in its own container on a host the user controls.

**Network exposure.** None to the internet. The host poller, `ant beta:worker poll`, gets its work by long-polling the API.

**Where the key comes from.** The sandbox side uses one credential, the environment key, created during one-time setup. Running `ant apply .` creates the self-hosted environment and the agent and writes their IDs to `claude-lock.json`. The user then copies `.env.example` to `.env`, mints a key for that environment in the Console (Environments, then the environment, then Keys), and sets it as `ANTHROPIC_ENVIRONMENT_KEY=` in `.env`.

**Where the key goes.** The poller claims work with it. The script `on-work.sh` then passes it into each container, and `ant beta:worker run` uses it there for the skills download, the lease heartbeat and the session's event stream.

**What the containers protect.** An agent runs arbitrary bash, so it can read its container's environment. The containers therefore limit the blast radius for the host, and they do not isolate sessions from each other.

**When sessions must be isolated from each other.** The repository's `docker-memory/` variant shows the per-session token split that provides this, and what it costs. In that variant the environment key never enters a container.